Joining a meeting with Zoom Meeting SDK Web 3.x has a precondition: the client has to be initialized first, with an awaited call that sets `zoomAppRoot` and `language`.

```javascript
await client.init({
  zoomAppRoot: document.getElementById('root'),
  language: 'en-US'
});
```

The `client` here comes from `ZoomMtgEmbedded.createClient()`, after importing `ZoomMtgEmbedded` from `'@zoom/meetingsdk/embedded'`. The SDK Upgrade Guide in the partner-built Zoom plugin for Claude, in the anthropics/knowledge-work-plugins repository, lists this under new initialization requirements for 3.x.